**Worked example: from a podcast episode to show notes and subtitles with Scriptivox**

Suppose a podcast producer has recorded an episode with two guests and has the Scriptivox transcription plugin connected to Claude. The producer wants chaptered show notes and a subtitle file for a video version of the episode.

While the file transcribes, the chat shows its progress. When it is finished, the transcript appears alongside the audio. Scriptivox's Claude marketplace listing says the text comes with speaker labels and timestamps, and that the service works accurately in 119 languages. To check a passage, the producer clicks a line, and playback starts from that spot.

Next the producer asks Claude for show notes. Claude can read the transcript and write show notes with chapters. The same step could instead produce captions or, for a recorded meeting, minutes with owners and due dates.

For the video, the producer opens the subtitle editor in the chat, which downloads files in either of two subtitle formats, SRT or WebVTT. The plugin's tools for this kind of work include `get_transcript`, `edit_transcript`, `edit_subtitles`, `export_transcript` and `find_in_transcripts`.

The chat also gives access to the producer's library of past transcripts. The plugin's organizing tools include `open_library`, `list_folders`, `move_to_folder`, `list_workspaces`, `move_to_workspace` and `list_tags`.